**`oauth` on a replacement `managedMcpServers` entry**

`oauth` is one of two fields, along with `headersHelper`, that can complete a `managedMcpServers` entry replacing a plugin's remote MCP server in Claude Desktop on 3P (third-party). With `oauth`, each user connects by opening **Plugins**, finding the entry's name under **From your organization**, and clicking **Add** next to it. The user then signs in once, and that sign-in serves tasks, chats, and Code sessions.